A predetermined format is a structure fixed in advance for Claude to follow when it summarizes legal documents. Supplying one produces structured, standardized summaries. Legal professionals can then grasp the key points of various documents quickly and compare one document with another more easily. The gains in readability and comprehension are especially noticeable with complex legal language or technical jargon.